**Ending dictation in Claude for M365**

Dictation in Claude for M365, the feature for speaking prompts into the chat input, can be ended in two ways. Clicking the microphone icon again stops listening. Pressing Enter stops listening and sends the prompt in one step. Both controls apply in the desktop versions of Excel, PowerPoint, Word, and Outlook, where dictation is offered to organizations that use direct Claude authentication.